**Location condition for the `verify` / `simplify` commit instruction in Claude Code**

The location condition decides which copies of a `verify` or `simplify` skill cause Claude Code (v2.1.286 or later) to tell Claude to run the skill before each commit. The skill qualifies when it loads at session start from the enterprise, personal or project location. A file with the same name in `.claude/commands/` qualifies as well, provided it loads from one of those locations. Three kinds of skill do not count: bundled skills, plugin skills, and skills from your claude.ai account.